**Doesn't Anthropic introduce my organization to the MCP server automatically once the `wag` credential exists?**

No, that step is yours. With workload authorization grants, the request-only Claude Managed Agents beta that lets an agent call an MCP server as itself, creating the credential returns an issuer URL that identifies your organization. You register the full URL with the MCP server's authorization server and give your agents access there. No single location applies to every server, since where you register depends on the server. Look in its documentation or admin settings for how to accept workload authorization grants.